**How the Claude Tag private app appears in HubSpot's audit log**

The private app that an admin creates in HubSpot for the Claude Tag HubSpot connector acts as its own identity in HubSpot's audit log. This matches how the connector authenticates: Claude uses the private app's token as its own credential and does not use a person's. The app carries the read scopes selected for it, such as `crm.objects.deals.read`.